**Compiler-happy but worried I'm missing a header**

*A teammate swears the Claude Files API is still in beta and that every request has to opt in with a special header. I'm wiring it into a Rust service with Anthropic's SDK and can't see where I'd even set one. Is he right?*

Not for the Anthropic Rust SDK. The Files API, which lets you upload a file and then refer to it by ID in messages, needs no beta header there. You reach it by calling `files()` on your client and chaining the operation you want:

```rust
let file = client.files().upload(upload).await?;
```

In that line, `upload` is an `anthropic::Upload` value describing the file. Nothing has to be switched on first, so you can't find a place for the header because none is required.